AWStats (Perl, about 43,000 lines) was the codebase in a Perl to Python and FastAPI trial of Anthropic's code-modernization plugin for Claude Code. The plugin produced 88 business rules (2 critical) and a six-phase plan that kept replacing AWStats with an existing product open as the alternative. Its security scan confirmed 48 findings, 9 of them high, with 7 of those in an optional module that runs as root, and refuted 14 of 62 as false positives.